Tier 1, Must-Haves (Deal Breakers), is the top level of the Negotiation Priority Framework in the `/review-contract` skill, part of the Legal plugin in Anthropic's knowledge-work-plugins repository. It holds issues where the organization cannot proceed without resolution. The skill lists four: uncapped or materially insufficient liability protections, missing data protection requirements for regulated data, IP provisions that could jeopardize core assets, and terms that conflict with regulatory obligations.